**`mcpServers`: the MCP config file format**

`mcpServers` is the top-level key of the JSON object that the Claude Code Base Action expects in an MCP config file, the file passed with `--mcp-config` in `claude_args`. Under it, each server name maps to an object with three fields: `command` (for example `"node"`), `args` (for example `["./server.js"]`) and `env`, which holds environment variables such as an API key.

```json
{
  "mcpServers": {
    "server-name": {
      "command": "node",
      "args": ["./server.js"],
      "env": {
        "API_KEY": "your-api-key"
      }
    }
  }
}
```